**Briefing for study teams: the closing summary of Step 4 in the clinical-trial-protocol skill**

*Subject.* The clinical-trial-protocol skill in Anthropic's anthropics/life-sciences repository has a Step 4 subskill for operations and statistics, and its instructions call for a concise summary at the end of the step.

*Contents.* The summary gives the intervention name, the protocol version and date, the Step 4 completion status, the sections generated, the operations file with its size, the sample size results, a DRAFT disclaimer and next steps. In the skill's example, the sample size block lists the primary endpoint, the sample size per arm, the total enrollment target, power and alpha.

*Status of the document.* The example disclaimer calls the protocol preliminary and lists five things it requires:
- biostatistician review and validation of sample size
- clinical expert review of all content
- Institutional Review Board (IRB) approval before implementation
- FDA Pre-Submission feedback, or feedback on the Investigational New Drug (IND) or Investigational Device Exemption (IDE)
- legal/compliance review

*What is not yet done.* Step 4 produces the last protocol sections without concatenating them. The single document, `waypoints/protocol_complete.md`, is created only when the user moves on to Step 5.

*Actions.* The example summary orders the next steps as follows. First, concatenate all sections in Step 5. Second, review the complete protocol. Third, validate the sample size calculation with a biostatistician. Fourth, submit to FDA for a Pre-Submission meeting, if applicable. Fifth, submit to the IRB for approval.